**Q: Our Claude calls are mostly one-shot classification requests. Any hidden cost to including the advisor tool "just in case"?**

There is one. The definition of the advisor tool, a beta feature, takes about 1,000 prompt tokens per request, and you pay for it even if the executor model never asks for advice.

Short, single-request tasks like yours are where this overhead matters most. A multi-turn agent loop with prompt caching pays for the definition at the cache-read price after the first request, whereas a one-shot task has no later turns of its own to benefit that way.

Measure the consult rate, meaning how often the executor calls the advisor, on your own tasks before leaving the tool in place.